# Exercise Set: Rewriting a 90,000-Word Manual with Claude Fable 5.1

A publisher wants Claude Fable 5.1 to modernize the wording of a 90,000-word manual that includes scanned diagrams. The rewrite should be about as long as the original.

**Problem 1. How many tokens is the text?**
With the current Claude tokenizer, introduced with Claude Opus 4.7, 1M tokens holds roughly 555k words (or 2.5M Unicode characters). That gives 90,000 ÷ 555,000 × 1M ≈ 162k tokens. The ratio for models before that tokenizer, about 750k words per 1M tokens, would suggest only 120k.

**Problem 2. Can the model take the manual as input?**
Yes. The text is far below the 1M-token context window, and Claude Fable 5.1 accepts images alongside text. Its output is text, so it cannot return redrawn diagrams as images.

**Problem 3. Does the rewrite fit in one response?**
No. Maximum output on the synchronous Messages API is 128K tokens, and 162k exceeds it. The older ratio would have wrongly suggested a fit. The job has to be divided, for instance by chapter.

**Problem 4. Would the Message Batches API lift the limit?**
A beta header, `output-300k-2026-03-24`, permits up to 300k output tokens in batches for Claude Haiku 5.5, Sonnet 5.5, Sonnet 5, Sonnet 4.6, Opus 5.5, Opus 5, Opus 4.8, Opus 4.7 and Opus 4.6. Claude Fable 5.1 is not listed as supporting it.

**Problem 5. What does the text cost?**
Count only 162k tokens in and 162k out. At $10 per million input tokens and $50 per million output tokens, that is $1.62 + $8.10 = $9.72. The Batch API takes 50% off both, for $4.86.